Every new hire at Fernando's company trips over the same oddities in the internal systems, and so does the agent he set up to help. His instructions tell it to "handle errors appropriately," which changes nothing.

What his Agent Skill lacks is a gotchas section, which is the highest-value content in many skills. Gotchas are facts specific to an environment that defy reasonable assumptions. Each one is a concrete correction to a mistake the agent will make unless it is told otherwise, so general advice doesn't belong on the list. Fernando adds a `## Gotchas` heading to the skill's `SKILL.md` instruction file and writes down each surprise plainly. One entry might note that the `/health` endpoint returns 200 even when the database connection is down.